**Q: Problem inversion in the Bio-Research plugin: how many strategies, and what are they?**

There are three. The Problem Inversion Strategies reference (Skill 7 in the Bio-Research plugin's scientific-problem-selection skill) groups them under one core principle, "Turn a problem on its head." The first is to unfix parameters, meaning you let something you had treated as fixed vary. The second applies when goal A cannot be reached: achieve a comparable goal B instead. The third is phrased as "I have the answer; what is the question?" and starts from the data you obtained, working backward to a question that those data answer.